manifest-reference.md is a reference file belonging to the plugin-structure skill in the plugin-dev toolkit for Claude Code. It serves as a complete field reference for `plugin.json`, the plugin manifest. Inside are descriptions and examples of all fields, the rules for path resolution, validation guidelines, and examples that set a minimal manifest against a complete one.